**Second reference in a pairwise eval**

A second reference is an additional set of frozen outputs in a pairwise eval of a Claude-powered app. It is created when a variant saturates near 100% win rate against the original frozen baseline and the metric stops discriminating. That variant's outputs are frozen as the new comparison target. The original reference is not replaced: both win-rate columns, one per reference, are carried forward into later rounds.